**How do I limit `anthropic_beta_effective_spend_limits` to a few specific people?**

Use the optional `user_ids` argument. In the Anthropic Terraform provider, it restricts the effective spend limits report to the members you list, identified by tagged user ID, the kind that begins with `user_`. Replace the placeholder below with a real ID:

```hcl
data "anthropic_beta_effective_spend_limits" "team" {
  user_ids = ["user_..."]
}
```

Two rules apply. The list accepts at most 100 entries. An empty list also matches nothing, so if you build `user_ids` from a variable and it ends up empty, the data source matches no members instead of reporting on everyone.